Fourthwall's plugin for Claude follows a simple sequence for designing merchandise, as its marketplace listing describes it. The user types ideas into the chat and receives live previews that show different colors and design placements. When satisfied with the result, the user can place an order. The listing states that no minimums are required for that order.